Frameworks and gateways that adapt requests by model ID need a release that recognizes Claude Sonnet 5.6. Such a layer decides which settings to send based on the model named in the request. When it does not know the new ID, such as `claude-sonnet-5-6` on the Claude API, it might send settings that Claude Sonnet 5.6 rejects. Examples of rejected settings on this model include sampling parameters like `temperature` and a thinking budget. Check the framework or gateway version when updating the model ID.